`limit` and `page` are the pagination query parameters of List Plugin Shares (`GET /v1/organizations/plugins/{plugin_id}/shares`) in the Claude Plugins API, which is for Claude Enterprise organizations. `limit` sets the number of items per page; it defaults to 20 and ranges from 1 to 100. `page` takes the `next_page` token from the previous response and has a maximum length of 2048. `next_page` is a string or null.

```bash
curl "https://api.anthropic.com/v1/organizations/plugins/$PLUGIN_ID/shares?limit=100" \
    -H 'anthropic-version: 2026-10-21' \
    -H "Authorization: Bearer $ANTHROPIC_API_KEY"
```